A founder building a medication-reconciliation tool for care homes has budgeted time to secure two separate agreements with Anthropic before any patient record reaches Claude: one so that nothing is stored, and one for health data.

One is enough. For organizations handling protected health information (PHI) on the Claude API, HIPAA readiness is designed as an alternative to zero data retention (ZDR), so ZDR is not needed on top of it.

The two work differently. ZDR keeps prompts and responses from being stored at rest after the API response is returned, except where needed to comply with law or combat misuse. HIPAA readiness allows data to be retained, with safeguards that protect PHI.

They also cover different feature sets. Context editing (`context_management`), for instance, is ZDR eligible but not HIPAA eligible. The founder should plan from the HIPAA column of the feature eligibility table.